**Q: Why would a webhook handler return 503 on purpose? I noticed the Zoom plugin's ingress sample can do that, and it seemed odd to me.**

It is deliberate, because a non-200 response triggers Zoom's retry, which gives at-least-once delivery. The `ingestWebhook` example in the partner-built Zoom plugin (anthropics/knowledge-work-plugins) returns 401 `invalid_signature` when signature verification fails. For a verified event it makes a durable write first, publishing to the `zoom.webhook.raw` topic, and only then acknowledges with 200. If that queue write fails, it returns 503 `queue_unavailable` so that Zoom sends the event again.

```ts
if (!verifyWebhook(raw, ts, sig, secret)) return res.status(401).send('invalid_signature');

try {
  // durable write first, then ack
  await queue.publish('zoom.webhook.raw', req.body);
  return res.status(200).send('ok');
} catch {
  // non-200 triggers Zoom retry for at-least-once delivery
  return res.status(503).send('queue_unavailable');
}
```